# Code review: a TypeScript support bot using a message thread

The change under review moves a chat to message threads, a beta Claude Messages API feature that holds the conversation on the server for a short time. It uses the helper in `@anthropic-ai/sdk`.

```typescript
import Anthropic from "@anthropic-ai/sdk";

const client = new Anthropic();

const thread = client.beta.messages.thread({
  model: "claude-opus-5-6",
  max_tokens: 16000,
  system: "You are a support agent for Acme. Keep replies short.",
});

await thread.send({ role: "user", content: "Hi! I have a question about an order." });
const reply = await thread.send({ role: "user", content: "How long does standard shipping take?" });
```

**The basic shape is right.** `client.beta.messages.thread({...})` builds the helper, and every turn is an awaited `thread.send({ role: "user", content: "..." })`.

**No extra replay wrapper is needed for three errors.** The author planned a handler for `thread_not_found`. The helper already resends the full conversation once for that code, and for `thread_already_continued` and `thread_continue_in_flight` too.

**Consider caching.** Threads add no caching on their own. Adding the optional `cache_control: { type: "ephemeral" }` at the top level of the helper's options caches each turn.

**Consider a fallback.** `unsupportedRequestBehavior: "continue_unthreaded"` makes the helper send without `thread` if the API refuses threads. One such case is an organization with HIPAA readiness enabled. Note the camelCase spelling, which differs from Python's `unsupported_request_behavior`.

**Persistence is missing.** The ticket says customers return to chats after the service redeploys. The helper's copy of the conversation lives only in process memory, so the bot must write the messages to its own store.